To add a new version to a skill on the Claude platform, a developer sends a POST request to that skill's versions path, filling in the skill's identifier for `{skill_id}`:

```
POST /v1/skills/{skill_id}/versions
```

The method matters, because a GET request to the same path lists versions instead of creating one. In the beta Skills API, the POST call is named Create Skill Version.